Weekly recaps for a fantasy-football league come from an old helper function that adjusts randomness and gives the model a fixed reasoning allowance. Pointed at Opus 4.8, the helper gets a 400.

Both settings are removed on Claude Opus 5.6, Claude Sonnet 5.6, Claude Opus 5.5, Claude Opus 5, Fable 5/5.1/5.2, Opus 4.8 and Opus 4.7. Sending any of the sampling parameters `temperature`, `top_p` or `top_k` returns a 400, so the developer deletes them. The one exception is Claude Sonnet 5.6, which can accept a default value before API version `2026-10-21`.

The fixed budget form, `thinking: {type: "enabled", budget_tokens: N}`, returns a 400 too. Adaptive thinking replaces it and takes no token budget:

```json
{"thinking": {"type": "adaptive"}}
```

Each setting triggers an error independently, so the helper has to lose both before the Opus 4.8 request passes.